The `k12-lesson-differentiation` skill from Anthropic draws a line, in its English language arts reference, between two kinds of sentence help for below-level students. A starter such as "The author argues that slavery was wrong because…" is rejected because it answers the task. A support such as "The author argues that ______ because ______" is accepted because it structures the student's own thinking without completing it. Another accepted example is "My claim is ______. One reason is ______."